**Q: I remember Bain & Company being the Claude partner that claims 60 years of domain knowledge plus applied AI. Have I got that right?**

That claim belongs to Boston Consulting Group. On the Claude marketplace's Service partners page, Boston Consulting Group says it brings strategic clarity "rooted in over 60 years of deep domain knowledge, combined with applied AI shaped by our practitioners." Bain & Company describes itself as a global consultancy that helps ambitious change makers define the future. Both firms are in the Global Premier tier, as is Cognizant, which says it helps clients modernize technology, reimagine processes and transform experiences.